The turn loops in anthropics/commerce-agents never edit or drop an earlier message. The commerce-prompt-caching skill gives two grounds: models that sign their thinking blocks require it, and it keeps the messages span a cache read. Trimming old tool results on the client would invalidate every later thinking block and break that span. A session runs on the model's context window, and a turn that goes past the window ends with a notice, `reply_notice` in `commerce_common/turn.py`.